**`rbac_group_` and `rbac_role_` prefixes in an RBAC Groups listing**

Two ID prefixes show up in Anthropic's sample output for listing RBAC Groups. `rbac_group_012rppKaSVsmTo6NqRDXQXNF` begins with `rbac_group_` and is the group's `id`. `rbac_role_016J8xVtKpDq3Wy9ZmN2hR4s` begins with `rbac_role_` and is an entry in the group's `role_ids` array. The same object carries `"source_type": "direct"` and `"type": "rbac_group"`, and its `name` is "Engineering". This sample belongs to the Claude API's List RBAC Groups endpoint, `GET /v1/organizations/rbac_groups`, which is offered only to Claude Enterprise organizations.